Months after it was deployed, a long-running service at a veterinary scheduling vendor reports that it recognizes none of the signatures on Anthropic's latest signed log statement. The service loaded the public keys once at startup and has held them in memory ever since.

That statement is a checkpoint of the Access Transparency transparency log, a beta feature read through the Compliance API. Its signing keys can change, and a verifier can cope in either of two ways. It can request `GET /v1/compliance/transparency_log/keys` on every run. Or it can hold the key set locally, in which case it must re-read that endpoint when a signature's `key_hash`, the 4-byte selector at the start of the decoded signature, matches no key it holds. This service lacks the re-read. Whatever the endpoint returns, a key is legitimate only if it appears in Anthropic's published key fingerprints.